`append_messages` on the Python tool runner (beta) for the Claude API will not cancel a tool. After `runner.append_messages(message, tool_results)`, the tool function executes regardless of the results you supplied. What does stop the function is leaving the loop with `break`, but the call then stays pending. Close the runner first:

```python
# inside the runner loop, after inspecting the yielded message
runner.close()
break
```

For an approval step that keeps the loop going, put the gate inside the tool function and have it return a "user declined" result instead of executing.